Ten criteria decide how a deal measures up to a fund's requirements in Anthropic's private-equity plugin. They are revenue range, EBITDA range, EBITDA margin, growth profile, sector fit, geography, deal size / EV (enterprise value), valuation expressed as a multiple (x EBITDA), customer concentration and management continuity. For each one, Claude sets the fund's Target beside the deal's Actual and marks Pass/Fail. When the fund's investment criteria are unknown, Claude asks the user for them. This table is the second step of the deal-screening skill in anthropics/financial-services.